**Older SDK runners can ignore denials (Claude Managed Agents)**

The session tool runner and the environment worker are SDK components that serve tool calls for Claude Managed Agents. In an older SDK they can execute every call, including a denied one, which makes `auto` or `always_ask` unsafe on the tools they serve. The latest SDK holds an `ask` until your code sends its `user.tool_confirmation`, and it is also the release that has the types for the new fields. Upgrade before setting either policy.